An external organization is the organization from which you serve all of your end customers, meaning your own customers, when you offer them Enterprise Frontier Safeguards (EFS). Keep it separate from the organization that you use internally. Promptable and non-promptable offerings can share it. Two platforms work differently: Claude Models on Google Cloud (Google managed) uses a separate project instead, and Amazon Bedrock uses a separate account.